**I assumed the advice in Anthropic's guide on scaling agentic coding came from real customer experience, not just theory. Is that right?**

That's right, going by Anthropic's own description. The guide on scaling agentic coding across an organization, published on claude.com, names two foundations for its advice: insights from Anthropic's Applied AI team and lessons learned from Anthropic's customers. Its foreword puts it this way: "Based on insights from Anthropic's Applied AI team and lessons learned from our customers, this guide shares best practices for rolling out agentic coding tools across your organization." So the recommendations for deploying tools such as Claude Code draw on both an internal Anthropic team and what customers' experience has taught the company.